**Q: I'm a bit wary of commands that drop files into my project. My understanding is that `/hookify` checks with me before it writes any rules. Is that right?**

Yes. The `/hookify` command from Anthropic's hookify plugin lays out four steps for Claude, and presenting findings to you comes before any rule file is generated or written:

1. Gather behavior information, from your arguments or from an analysis of the conversation.
2. Present the findings to the user.
3. Generate rule files for each confirmed behavior.
4. Create the files and confirm what was made.

In the second step you choose which behaviors become rules, whether each one warns or blocks, and which patterns trigger it.